**Specific circumstances and local law**

Local legal requirements and the particular facts of a case shape how Anthropic handles a concern that someone's personal data was included in a response from Claude. Anthropic looks at the circumstances specific to what was submitted and does so in line with those local requirements. That is its stated approach to privacy rights requests of this kind, described in the Privacy Center for consumer offerings including Claude Free, Pro and Max.